Last month, startup founder Amara tidied up her list of finished remote coding tasks. Now a customer reports a bug in the same feature, and she tries to send one more instruction to the old task from her terminal. The reply says the session `is archived and cannot accept new messages`.

An archived Claude Code cloud session rejects messages sent with `claude --cloud <session-id>`. The full text is `cloud session <id> is archived and cannot accept new messages`, with the session's ID in place of `<id>`. The remedy is to start a new cloud session. Amara can do that from the browser at claude.ai/code, from the **Code** tab in the Claude mobile app, from the Desktop app, or from the terminal with `claude --cloud`, and describe the bug there.